**`bash_code_execution_tool_result` content block**

`bash_code_execution_tool_result` is the content block for bash code execution outcomes in a beta Claude Messages API response (`POST /v1/messages`). It has a `tool_use_id`, and its `content` is a `bash_code_execution_result` or a `bash_code_execution_tool_result_error`. The result form contains `stdout`, `stderr`, `return_code`, and a `content` array of `bash_code_execution_output` blocks with a `file_id` each.

```json
{
  "type": "bash_code_execution_tool_result",
  "tool_use_id": "...",
  "content": {
    "type": "bash_code_execution_result",
    "stdout": "...",
    "stderr": "",
    "return_code": 0,
    "content": [{"type": "bash_code_execution_output", "file_id": "..."}]
  }
}
```